One browser can have two tabs open on your connector's sign-up flow, and your authorization server has to keep them apart. In the beta for signing in with Claude, each incoming authorization request from Claude gets its own new random value for this purpose. After the usual validation, the server files the request and the time of arrival in the browser session under that value, and the pages it shows pass the value forward. These actions make up the step called saving Claude's request, which comes before any login page or redirect.